A game studio prototyped its quest-design tool with Claude Mythos 5.1 on the Claude API, condensing each brainstorming session when a designer closes a storyline. Production will run on Claude Platform on AWS, and the team must pick a model that keeps this behavior.

The behavior is on-demand compaction: the app sends the `compaction` parameter with the `compact-2026-09-04` beta header and continues from the summary block that comes back. Claude Platform on AWS offers it in beta on the Messages API, and no Claude Mythos model is on that platform's list. The studio can choose from:

- Claude Fable 5, 5.1 and 5.2
- Claude Opus 4.6, 4.7, 4.8, 5, 5.5 and 5.6
- Claude Sonnet 4.6, 5, 5.5 and 5.6
- Claude Haiku 5.5

Claude Mythos 5.1 remains supported for this feature on the Claude API.